# Troubleshooting Claude Code hooks and permission rules

**Claude ended its turn while the typecheck still failed.**
First check the `Stop` hook, the command that runs when Claude tries to finish. In `.claude/settings.json` it should look like this:

```json
{"hooks": {"Stop": [{"hooks": [{"type": "command", "command": "pnpm tsc --noEmit 1>&2 || exit 2"}]}]}}
```

Exit code 2 is the signal that blocks the stop, and `1>&2` moves the compiler errors to stderr, the stream that Claude gets as the reason to continue. If the hook is correct, the block limit is a possible cause. Once a hook has blocked eight consecutive stops with no tool call between them, Claude Code overrides the next block and the turn ends. Raise the limit with `CLAUDE_CODE_STOP_HOOK_BLOCK_CAP`.

**A file was edited but Prettier didn't run.**
Suppose your `PostToolUse` hook, which runs after a tool call, has `"matcher": "Edit|Write"` and this handler:

```json
{"type": "command", "command": "f=$(jq -r '.tool_input.file_path') && npx prettier --write --ignore-unknown \"$f\""}
```

It fires after `Edit` and `Write` calls only. An edit made with the `Bash` tool falls outside the `matcher` and doesn't trigger it.

**A denied file or domain was reached anyway.**
Permission rules look at tool calls, not at what the call is meant to achieve. A `Read` deny rule covers some Bash commands, `cat .env` among them, but a script that opens the file is outside its reach. A `WebFetch` deny rule leaves `curl` to the same domain untouched unless the sandbox is on.

**The sandbox is on, yet Claude asks to run a command outside it.**
This is the default. The sandbox, enabled with `/sandbox`, limits Claude's shell commands at the OS level, and Claude may request an unsandboxed retry through the normal permission flow. Strict sandbox mode, found in the `/sandbox` **Overrides** tab, switches the retry off.